One paragraph in Priya's grant application reads badly. Her usual routine is to copy the text into a chat, explain what the rest of the application says, and paste the rewrite back into her Google doc. She wants to point at the paragraph and have it fixed where it stands.

The Claude for Google Workspace add-on, announced by Anthropic on October 6, 2026 in public beta on all paid plans, gives Claude three abilities that fit this job. Claude can read the open Google Docs, Sheets, or Slides file, it can see what the user has selected, and it can make changes directly in that file. Priya selects the paragraph and asks for a revision in the sidebar. In the default "Ask before edits" mode, the change first appears as an approval card, and Claude waits for her approval.